**My second tunnel client logged `relay authenticated`, but there's an `at capacity` line as well. Good enough to carry on with the no-gap Compose change?**

Stop there. For a Claude Enterprise MCP tunnel on Docker Compose, this check has two parts: the log must show `relay authenticated` and must have no `at capacity` line.

The step comes after the second Compose project's proxy is listening. It runs in the same shell, with `NEW` holding that project's name:

```bash
docker compose -p "${NEW:?}" up -d && sleep 5 && docker compose -p "$NEW" logs tunnel-client
```

Because your check failed, remove the new project with `docker compose -p "${NEW:?}" down` before retrying, and undo or correct the edit immediately. The method also requires the tunnel to be below its tunnel client limit.